**Reading a response made of several block types**

Samir's helpdesk script used to treat every piece of a Claude reply as plain answer text. After he let the model reason first, the reply began to hold other kinds of pieces, and his printing code no longer matched them.

With thinking enabled on Claude Sonnet 5.5, the approach in the Anthropic Python SDK is to loop over `response.content` and branch on `block.type`. A `thinking` block has `block.thinking` and `block.signature`, a `redacted_thinking` block has `block.data`, and a `text` block has `block.text`.

```python
for block in response.content:
    if block.type == "thinking":
        print(block.thinking)
        print(block.signature)
    elif block.type == "redacted_thinking":
        print(len(block.data))
    elif block.type == "text":
        print(block.text)
```

On this model the thinking text is empty unless the request passes `thinking={"type": "adaptive", "display": "summarized"}`. Samir may print these blocks however he likes, but he must send them back unaltered in follow-up requests.